**Cache segments and the direction of invalidation in Claude prompt caching**

A cache segment is the part of a prompt that ends at a `cache_control` breakpoint in a Claude Messages API request. When a request has several breakpoints, changing one segment invalidates that segment along with everything that follows it. Segments positioned before the change stay valid. In a prompt ordered as tools, instructions, documents and conversation, for example, rewording the instructions leaves the tools segment cached and invalidates the other three.